US-only inference needs a workspace-by-workspace check in a new internal organization for Enterprise Frontier Safeguards (EFS), which is in beta. The internal organization is where a platform company's own staff use Claude. If the company created it in the Verification Portal and also uses US-only inference, it should confirm that each workspace there has the setting, and do so before sending any requests.